A crop-monitoring startup reaches Claude through Claude Models on Google Cloud (Anthropic managed). Its backend developer is adapting an organization-management script from a friend whose company works in the Claude Console, and the script's first line expects a secret that begins with `sk-ant-admin01-`. She has no such secret and asks where to get one.

She shouldn't look for one. That prefix belongs to a Console Admin API key, a credential for managing a Claude Console organization. On Claude Models on Google Cloud (Anthropic managed), a program uses that platform's own credentials instead of an Admin API key. The same rule holds on Claude Platform on AWS, where that platform's credentials take the key's place. She changes the script to authenticate with her platform's credentials, and she checks which Admin API endpoints can be called on her platform before porting each call.